**Q: Code review flagged my script for calling `ant beta:agents retrieve` without setting an `anthropic-beta` header. Is the reviewer right?**

No, the call is complete as written. In `ant`, the command-line tool for the Claude API, beta resources live under the `beta:` prefix. That group includes agents, sessions, deployments and environments. Any command in that namespace attaches the `anthropic-beta` header that matches its resource, with nothing extra from you:

```bash
ant beta:agents retrieve --agent-id agent_01...
```

The reviewer may be thinking of `--beta <header>`. That flag is an override. Use it only when you want something other than the header `ant` would pick, for example to opt into a different schema version. For an ordinary call to a beta resource, leave it off.